# Worked example: browser state across four calls

An application runs browser toolset member calls and returns each outcome to the Claude API's beta Messages endpoint. Successful `tool_result` blocks include a `browser_state` block, which describes the browser after the call. The tab entries below show only the fields under discussion.

**Call 1 opens a report in a new tab.** The tab remains open at the end of the call, so it gets a `tab_opened` entry in `state_changes`. That entry holds just the `tab_id`, while the title and URL sit in `tabs`.

```json
{"type": "browser_state",
 "tabs": [
   {"tab_id": "t1", "title": "Home", "url": "https://example.com/"},
   {"tab_id": "t2", "title": "Report", "url": "https://example.com/report", "active": true}
 ],
 "state_changes": [{"type": "tab_opened", "tab_id": "t2"}]}
```

Tab `t1` is listed although it did not change, because `tabs` is the whole inventory (100 entries at most, possibly none). With two tabs present, exactly one is marked active.

**Call 2 opens tab `t3` and then fails.** The error result has no `browser_state` block.

**Call 3 starts two downloads.** Its `tabs` now lists `t3`, with no late `tab_opened` for it. The large file is still transferring and is reported as `download_started`. The small file finishes within the call, so it is reported once, as completed, with no preceding `download_started`. A result allows at most one state change per `download_id`.

**Call 4 sees the large file finish.** The completion reuses the `download_id` from call 3's `download_started`.

Each of these results may also set `toolset_name`, the toolset family of the `tool_use` that it answers.